Someone who wants Claude to work with their Meta ad data, examining their own ad creative and looking through competitors' ad libraries, can find a plugin for that purpose in the Claude marketplace. The plugin links Claude to the user's Meta ad data so that both kinds of analysis are possible. Its name is Motion Creative Analytics, and its marketplace page offers an "Add to Claude" link.